Tomasz tests a fitness app's assistant. It answers "How many pounds is 5 kilograms?" plausibly, yet he can't tell whether his team's conversion code ran or Claude simply knew the figure. He has been adding print statements inside the function.

The message stream of the Claude Agent SDK already shows this. While `query` runs, it yields `AssistantMessage` objects, which contain the tool calls Claude made during that turn. Each call appears as a `ToolUseBlock` with the tool's name and input. The final answer arrives in a `ResultMessage`.

Tomasz prints every `ToolUseBlock` first and the `ResultMessage` text afterward. That output reveals when Claude is using the custom tool and when it is answering from its own knowledge. He reads the names carefully: tool search is on by default, so a `ToolSearch` call may appear as Claude loads the deferred tool schema.